Elena, a freelance developer, needs her client's app to change an existing email conversation. She assumed a `PUT` to the conversation's own address would do it, since drafts are updated that way, but she finds no such call listed.

In the Zoom Mail API, an email thread is updated with a `POST` to a `modify` path beneath the thread:

```
POST /emails/mailboxes/{email}/threads/{threadId}/modify
```

The operation ID is `update_email_thread`, and its summary is "Update the specified thread". Elena fills in `{email}` for the mailbox and `{threadId}` for the thread, using the base URL `https://api.zoom.us/v2`. Individual messages follow the same pattern, with `update_email` at `/emails/mailboxes/{email}/messages/{messageId}/modify`. The Zoom plugin's Mail reference in anthropics/knowledge-work-plugins notes that scopes are set per operation, so she checks the API Hub page before coding.